**Skills with and without slash commands in Claude for Financial Services**

Anthropic's anthropics/financial-services repository has a Skill & Command Reference covering four vertical plugins: financial-analysis for core modeling, Excel and deck QC; investment-banking for deal materials and execution; equity-research for coverage and publishing; and private-equity for sourcing through portfolio operations. Some skills pair with a slash command that the user triggers explicitly, and others have none. Claude draws on skills automatically when they are relevant. The table contrasts both kinds.

| Plugin | Skill | Command | Purpose |
|---|---|---|---|
| financial-analysis | ppt-template-creator | `/ppt-template` | Creates reusable PPT template skills |
| financial-analysis | competitive-analysis | `/competitive-analysis` | Competitive landscape and market positioning |
| financial-analysis | deck-refresh | none | Re-links and refreshes embedded charts and tables across a deck |
| financial-analysis | ib-check-deck | none | QC of presentations for errors and consistency |
| financial-analysis | pptx-author | none | Produces a `.pptx` file headlessly (Managed Agent mode) |
| financial-analysis | xlsx-author | none | Produces a `.xlsx` file headlessly (Managed Agent mode) |
| financial-analysis | skill-creator | none | Guide for creating new skills |
| investment-banking | strip-profile | `/one-pager` | One-page company profiles for pitch books |
| investment-banking | cim-builder | `/cim` | Drafts Confidential Information Memorandums (CIMs) |
| investment-banking | teaser | `/teaser` | Anonymous one-page company teasers |
| investment-banking | pitch-deck | none | Populates pitch deck templates with data |
| investment-banking | datapack-builder | none | Builds data packs from CIMs and filings |

Managed Agent mode refers to deployment through the Claude Managed Agents API behind a firm's own workflow engine, the alternative to installing the content as a Claude Cowork plugin.